**Q: We're on Claude Enterprise, and I'm writing some admin tooling. Suppose I block a connector through the Admin API and change my mind later. Am I stuck with the block as far as the API goes?**

You aren't. The connector endpoints in Claude's Admin API let admins both set blocks on connectors and remove them, so your tooling can take a block off as well as put one on. Writes through these endpoints need the `write:connector_requests` scope, and every change you make through the API is recorded on the compliance activity feed.

Anthropic announced the endpoints in the Claude changelog on December 9, 2026. They are in beta on Enterprise plans, and HIPAA organizations aren't included.